A logistics startup has an agent that starts a slow route optimization job. While the job runs, the agent either calls a homemade status checker over and over or ends its turn with nothing useful to say.

The Claude API offers the wait tool for this, as part of async tools, where an application answers a slow custom tool call immediately and delivers the output later. The wait tool gives Claude a way to wait for that output. On a model that supports async tools, the team declares it in `tools`:

```json
{ "type": "wait_20261101", "name": "wait", "max_wait_seconds": 600 }
```

The API tells Claude the value of `max_wait_seconds`, here 600 seconds, but does not enforce it. The startup's own tool loop has to apply that limit and answer the wait call when time runs out.